Deleting a customer-managed encryption key in your key management service (KMS) has a lasting effect on Claude API organization webhooks (beta) when endpoints in the default workspace depend on that key. The failures that an unusable key causes, both in deliveries and in Admin API requests for endpoints, become permanent. The organization also loses the ability to create another organization webhook endpoint.